The runner of a Claude Code self-hosted environment is the process that executes cloud sessions on your organization's host, and the steps that involve it or the terminal require no claude.ai role. An Owner can create the environment on claude.ai and pass its secret to a colleague who isn't an Owner, and that colleague can then do the host-side work. Where a setup step checks status in the admin UI, the runner's own log lines carry the same signal. Self-hosted environments are in public beta on Team and Enterprise plans.